**Can `previous_message_id` be an ID from my own database, like a conversation key?**

No. In a Claude API request, `diagnostics.previous_message_id` takes the `id` of the previous response. Cache diagnostics works by saving a lightweight fingerprint of each request that includes the `diagnostics` object, and it files that fingerprint under the response `id`. That value is what the API uses to find the stored fingerprint to compare your new request against. In the Python SDK, if `r1` is the earlier response, the argument on the next `client.beta.messages.create(...)` call is:

```python
diagnostics={"previous_message_id": r1.id}
```

The earlier request must itself have carried `diagnostics`. On a first turn, with no earlier response, send `null` (`None` in Python).